The `fto-triage` skill, part of the ip-legal plugin in Anthropic's claude-for-legal repository, takes a first look at patents that might block a product (freedom-to-operate, or FTO, triage). Before any triage, it tells Claude to read the practice profile at `~/.claude/plugins/config/claude-for-legal/ip-legal/CLAUDE.md`. Five items come from that file: the user's role, where the practice is registered and enforces, the patent outside counsel, the available integrations, and the decision posture on subjective legal calls. Role means lawyer or non-lawyer, and it changes the work-product header and the non-lawyer gate. The skill never concludes "does not infringe."